A developer at a grocery delivery startup is writing a nightly job that lists the organization's Claude machine identities. She has begun a helper that trades the CI system's identity token for an access token and attaches it to requests.

With Anthropic's Python SDK, that helper is unnecessary. For Workload Identity Federation (WIF) calls to the Admin API, the SDK and the `ant` CLI send the access token found in `ANTHROPIC_AUTH_TOKEN`. In an automated workload configured with the federation environment variables, they perform the exchange themselves. There she should unset `ANTHROPIC_API_KEY` and `ANTHROPIC_AUTH_TOKEN`, since both take precedence over federation. Either way, the client takes no arguments:

```python
client = anthropic.Anthropic()

service_accounts = client.organization.service_accounts.list()
```

A curl-based job works differently: it mints the `org:admin` token itself, holds it in `ANTHROPIC_AUTH_TOKEN`, and sends it in the `authorization: Bearer` header.